**Keeping other organizations' Claude Tag tokens out**

A Claude Tag identity token can have a valid signature, issuer, audience and expiry and still belong to someone else, since all Claude Tag organizations share one issuer. To close that gap in Federated agent access, the verifier compares the `sub` claim with a list of its own agents' full subjects. Where a list isn't practical, the fallback is confirming that `sub` begins with the organization's **Subject prefix** or that `tenant` matches the organization ID. No JWT or OIDC library handles this on your behalf. It is the subject check.